**SEP-2260 and the JSON-RPC Request Id**

SEP-2260 (2026-02-16) ties the Model Context Protocol (MCP) requests `roots/list`, `sampling/createMessage` and `elicitation/create` to an identifier. Logically, each one MUST be associated with a valid client-to-server JSON-RPC Request Id, meaning the id of a request that the client sent. At the time of the proposal, the MCP Data Layer did not enforce this association, so the proposal stated it as a logical requirement.